**Q: I'm testing `@modelcontextprotocol/server-filesystem` with the MCP Inspector CLI and can't find the roots flag. Is it `--method roots/set`?**

Neither exists: the MCP Inspector CLI has no roots flag and no `roots/set` method. The config file is the only durable way to give a run its roots. Roots are what a Model Context Protocol server receives when it calls `roots/list`, and `@modelcontextprotocol/server-filesystem` makes that call to learn its allowed directories.

Configure the roots on the server's entry in the config file, then select that entry:

```bash
mcp-inspector --cli --config ./mcp.json --server myserver --method tools/list
```

Roots configured for a server are advertised when the CLI connects, so a server that calls `roots/list` gets them.